# Worked Example: Ray Okonkwo's Monday Pack

The report-pack skill in Anthropic's Small Business plugin illustrates its delivery with Ray Okonkwo of Okonkwo Mechanical. The skill assumes that an owner like Ray already knows which report he wants and only needs it to arrive on Monday without his chasing it. Two skills are chained to make that happen: `report-builder` for the pack and `business-pulse` for the surrounding picture.

**The pack.** Ray's report covers revenue by crew versus last year, AR (accounts receivable) aging, and labor as a percent of revenue.

**The pulse.** Claude then invokes `business-pulse` for the same period that the pack covered. That skill returns cash, sales trend, pipeline, a watch list and the one thing needing attention. It serves as context rather than a second report, and it answers the question "the numbers moved, but is the business fine?" Ray's pulse shows cash at USD 61,400, two invoices past 60 days and one van still down.

**The message.** Everything reaches Ray at once, in a fixed order: the pack summary, the pulse in two or three lines, and then the workbook. Sending two separate deliverables is forbidden, because a pack and a pulse arriving apart are two things to read, while together they make one briefing. In the skill's telling, Ray reads both in ninety seconds.

**The artifact.** Claude also renders the briefing as one HTML artifact in the house style from `../../shared/artifact-style.md`. It adds to the chat summary and workbook and never replaces them. Ray's headline metrics become stat tiles with their comparisons as context lines, and his grouped report rows form a table with tabular-nums. The pulse has its own panel below, where watch-list items carry warn or critical status pills. Any source that is down is named in one quiet footer line.